A game programmer reverted two of Claude Code's edits and typed "I didn't ask for that" once. He wonders whether an automatic review of the session would notice these moments. The `/hookify` command of the hookify plugin (anthropics/claude-plugins-official) launches its conversation analysis through the Task tool:

```
"subagent_type": "general-purpose",
"description": "Analyze conversation for unwanted behaviors"
```

The prompt sent with it has the agent read user messages and look for four signals: explicit requests to avoid something ("don't do X", "stop doing Y"), corrections or reversions where the user fixes Claude's actions, frustrated reactions ("why did you do X?", "I didn't ask for that"), and repeated issues, meaning the same problem multiple times. His reverted edits match the second signal and his remark matches the third.